About a month separated the notice from the cutoff: June 25, 2026 to July 24, 2026. In that window, developers whose Claude API code sent `speed: "fast"` to `claude-opus-4-7` needed to change it, since those requests would fail with an error once the cutoff passed. The stated replacement was fast mode on Claude Opus 4.8. The notice in question was the deprecation of fast mode for Claude Opus 4.7.